# Lab exercise: count the turns that a fallback model served for Claude Fable 5.2

**Goal.** Write a bash function that inspects a Claude Messages API response saved as a JSON file. The request went to `claude-fable-5-2` with the beta `fallbacks` parameter, which lets another model take over when Claude Fable 5.2 declines.

**Why count.** The rescue run is charged at the fallback model's own rates, and a mid-stream decline is still charged at normal rates, so rescued turns affect spending.

**Before you start.** Gather responses from direct Messages API calls. The Batches API rejects `fallbacks`, Amazon Bedrock, Vertex AI and Microsoft Foundry do not offer it, and Anthropic's documentation does not list it for Claude Platform on AWS.

**A tempting wrong answer.** Counting `content` blocks of type `fallback` undercounts. Each block records a switch by a model that ran and declined in that turn, from `from.model` to `to.model`. Sticky turns, which a fallback model can serve with no such block, would be missed.

**Solution.**

```bash
inspect() {
  jq -r '.content[] | select(.type == "fallback") | "switch: \(.from.model) -> \(.to.model)"' "$1"
  if [ "$(jq -r '.stop_reason' "$1")" != "refusal" ] && \
     jq -e '[.usage.iterations[]? | select(.type == "fallback_message")] | length > 0' "$1" > /dev/null; then
    echo "rescued"
  fi
}
```

**Discussion.** The first command only prints switch points. The count relies on a `fallback_message` entry in `usage.iterations`, which also covers sticky turns. The `stop_reason` comparison is required because the fallback model may refuse too, and such a turn was not rescued.